In the Foundry portal, an administrator at a craft-brewery supplier named a Claude Opus 5.6 deployment `order-helper`. The developer wiring up the ordering assistant never heard about the name, sent `claude-opus-5-6`, and received `Deployment not found`.

Claude in Microsoft Foundry expects the deployment name in `model` (written `Model` in C# and Go). That name defaults to the model ID, such as `claude-opus-5-6`, but a custom name takes its place. In Python, given an `AnthropicFoundry` client:

```python
message = client.messages.create(
    model="order-helper",  # the deployment name
    max_tokens=1024,
    messages=[{"role": "user", "content": "Hello!"}],
)
```

For either `Deployment not found` or `Model not found`, three checks apply: the model has actually been deployed, `model` holds the deployment name, and the model or deployment is available in the Azure region.